`claude -p` runs and Agent SDK sessions give you no chance to answer a question from an MCP task, which is a long job that a Model Context Protocol server runs itself. If the task asks for input there, Claude Code asks the server to cancel the task. It does so without running any `Elicitation` hooks that you have configured and without calling the Agent SDK's `onElicitation` callback. In an interactive terminal session, by contrast, the question opens as an elicitation dialog that you can answer.